Getting the agent identity signing key to a self-hosted Claude Managed Agents server under Docker Compose changes how `cma-server` gets its mounts. That service stops reading the `x-server-mounts` list, so your edits to the list belong in the `volumes:` block that you uncomment in `docker-compose.yml` after removing the `volumes: *server_mounts` line above it. Before editing, move the key's directory with `mv agent-identity compose/agent-identity` when the archive includes `compose`. Afterward, set ownership from its parent directory with `sudo chown -R root:root agent-identity`. Rootless Docker and Docker Desktop on macOS skip the ownership change.